**Do I have to build and ship my own image before a Claude Managed Agents session can run code in the cloud?**

You don't. In a cloud environment for Claude Managed Agents (beta), Anthropic runs the sandbox, meaning the isolated workspace where the agent executes commands and handles files. Every session receives its own fresh Linux container on Anthropic-managed infrastructure, and common languages, databases, and utilities are installed already.

There is nothing on your side to operate. Two things remain your choice: the network rules for the environment, and any extra packages to install. If your agent needs a package beyond the preinstalled set, you choose it as an extra to install, and Anthropic still runs the container.